Sofia is coding a stock comparison bot and wants Claude to trim web results with code before reading them. She needs the exact request.

On the Claude API, this feature is dynamic filtering, released February 17, 2026. It is on by default with the new web search and web fetch tools on Claude Sonnet 4.6 and Claude Opus 4.6. Sofia lists both tools in the `tools` array, with the types `web_search_20260209` and `web_fetch_20260209`. Anthropic's example uses the model `claude-opus-4-6`:

```json
{
  "model": "claude-opus-4-6",
  "max_tokens": 4096,
  "tools": [
    {
      "type": "web_search_20260209",
      "name": "web_search"
    },
    {
      "type": "web_fetch_20260209",
      "name": "web_fetch"
    }
  ],
  "messages": [
    {
      "role": "user",
      "content": "Search for the current prices of AAPL and GOOGL, then calculate which has a better P/E ratio."
    }
  ]
}
```

Each tool entry carries a `type` and a `name`, and the example includes no separate filtering setting.